A test in Ravi's suite keeps failing. He is a QA engineer checking pagination logic, so he requests a service account's workspaces one at a time and asserts that each page holds a single item. The first page arrives with two.

His assertion is too strict for List Workspaces For Service Account, a beta endpoint of the Claude API. If the service account has no explicit default-workspace membership, its implicit one (`implicit: true`) comes first on the first page. With `limit=1`, that first page may then return up to 2 entries, the implicit entry plus one explicit membership, so that a pagination cursor can be derived:

```
GET /v1/organizations/service_accounts/{service_account_id}/workspaces?limit=1
```

Ravi should allow up to two entries on the first page. The endpoint requires an `org:admin` OAuth access token and does not accept Admin API keys.